Every night Diego's script asks Claude to look over a few listings on a rental site, and every morning he finds browser sessions still open on the server, even though each job finished cleanly.

The cause is a deliberate choice in the Anthropic TypeScript SDK. Its beta tool runner, `beta.messages.toolRunner()`, never closes a browser toolset (`browser_toolset_20260801`) instance. Closing is the developer's job, done with `browser.close()`. Because the runner leaves the instance open, one browser can serve several runs, and Diego can close it once at the end:

```ts
const client = new Anthropic();
try {
  for (const content of tasks) {
    const runner = client.beta.messages.toolRunner({
      model: 'claude-sonnet-5-6',
      max_tokens: 1024,
      tools: [browser],
      messages: [{ role: 'user', content }],
    });
    for await (const message of runner) console.log(message);
  }
} finally {
  await browser.close();
}
```

The `finally` block makes the close happen even when a run throws.